Halfway through a Claude Code session, Marco saved a new agent file into his team's plugin, tried to call it and got nothing. His habit had been to quit everything, reopen it and hope the file was written correctly.

Claude Code has to load a newly added plugin component before it can be used. Marco has two ways to make that happen: run `/reload-plugins` inside the running session, or start a new session.

He can also check the component's file before loading it. In his shell, from the plugin directory, he runs:

```bash
claude plugin validate .
```

The two commands run in different places. `claude plugin validate .` is a shell command issued from the plugin directory, and `/reload-plugins` is typed inside Claude Code. His routine becomes saving the file, validating it in the shell, then reloading in the session he already has open.